Supervisors at a cosmetics manufacturer email screenshots of finished Claude courses to the training team, who type them into the company's learning management system. The developer who maintains that system wants the records to arrive without any screenshots.

The Admin API on Claude Platform supplies them. It lists an organization's Claude Academy enrollments, each of which is one member's record in one of Anthropic's courses on using Claude. From that list, the learning management system can show who took which course and who completed it. In the Python SDK, the call is:

```python
import anthropic

client = anthropic.Anthropic()
enrollments = client.organization.academy.enrollments.list(
    order_by="updated_at", order="asc", limit=1000
)
```

The developer should confirm eligibility first. The enrollments endpoint serves only Claude Enterprise organizations, and an Enterprise organization with HIPAA readiness enabled can't use it. The call needs an Enterprise Admin API key with the `read:academy` scope.